Fast mode, Anthropic's research preview that generates output much faster at premium pricing, added Claude Opus 4.7 on May 12, 2026. Anthropic stated that pricing, rate limits, and access for Opus 4.7 were the same as for fast mode on Claude Opus 4.6. Access was by waitlist.